Totals that look too low in a daily Claude Code report can come down to sign-in method. An engineer who logs in with a Max plan, for instance, has that usage credited to their claude.ai organization, and the same applies to subscriptions like Pro, Team or Enterprise. None of it reaches the responses of the Claude Code Analytics API. To follow that usage, turn to the Claude Enterprise Analytics API (Enterprise only), the Analytics dashboard in claude.ai (Team and Enterprise), or OpenTelemetry export (any plan).